EconomicData is the numerical tool of the Oxford Economics MCP connector, a plugin listed in the Claude marketplace. It returns economic data and forecasts as numbers. The tool covers two kinds of request: figures for single indicators, and comparisons across regions. Its counterpart in the connector, EconomicAnalysis, provides narrative answers.